Before attempting to download a Zoom Contact Center recording, an integration should look at its duration and status. Not-ready and no-recording states need explicit handling, newly completed engagements call for retries with bounded backoff, and empty or partial recording metadata needs a fallback. The Zoom plugin for Claude offers this pattern for two forum complaints: a recording row with no available media or transcript, and a transcript download that fails or whose payload is not what was expected.